**Q: A colleague told me that Anthropic's `/legal-response` command won't give a standard templated reply to an NDA request when the other side is a competitor. True?**

Your colleague is right. The legal-response skill in Anthropic's Legal Productivity Plugin handles NDA requests from business teams under the type `nda` or `nda-request`, and a competitor counterparty is one of its escalation triggers, the conditions that call for escalation instead of a templated response. Three more triggers are specific to NDA requests: the NDA involves government classified information, the business context suggests that it is for a potential M&A transaction, or the request involves unusual subject matter. The skill's examples of unusual subject matter are AI training data and biometric data.